**Delete RBAC Group (Claude API, beta)**

Delete RBAC Group is the beta Claude API endpoint that deletes one RBAC Group from a Claude Enterprise tenant. The group is named by its `rbac_group_id` in the path:

```
DELETE /v1/organizations/rbac_groups/{rbac_group_id}
```

The endpoint has a conditional restriction. Groups with source type `"scim"`, meaning those provisioned by an identity provider, cannot be deleted via the API while a directory is connected.